Each time a model railway hobbyist names a manufacturer whose site the layout assistant may not open, the app discards the conversation and starts over with a longer site list. The track plan discussed so far is lost.

A restart isn't needed on Claude Managed Agents (beta, header `managed-agents-2026-04-01`). The domain lists on `web_search` and `web_fetch` can change during a session. Wait until the session is idle, then update its tools with the revised `allowed_domains` (the only reachable hosts) or `blocked_domains` (hosts never reached). The new lists hold for the rest of that session.

The API validates the update under the usual rules: one list per tool entry, 1 to 64 domains, no duplicates. In a cloud environment with `limited` networking, the update also checks `allowed_domains` against the environment's `allowed_hosts`.